The marketing lead at a small cycling shop asked Claude for a product page and found the colors cautious: several shades, evenly spread, with none in charge. The color instruction in Anthropic's `<frontend_aesthetics>` prompt, published November 12, 2025 in "Improving frontend design through Skills," addresses this case:

```
- Color & Theme: Commit to a cohesive aesthetic. Use CSS variables for consistency. Dominant colors with sharp accents outperform timid, evenly-distributed palettes. Draw from IDE themes and cultural aesthetics for inspiration.
```

The line asks four things of Claude. It should commit to one cohesive look, keep the colors consistent through CSS variables, prefer dominant colors with sharp accents, and take inspiration from IDE (code editor) themes and cultural aesthetics. The reason, as the prompt itself states it, is that dominant colors with sharp accents do better than timid palettes. The marketing lead can add this line to his request.